**Titling, describing, citing and caching a document for Claude**

To label a document in a Claude Messages API request, supply a string no longer than 500 characters and not empty; that is `title`. Accompanying context goes in `context`, which also cannot be an empty string. Citation settings are an object, `citations`, whose `enabled` boolean may be left out. A cache breakpoint is set with `cache_control`. None of the four is required on a `document` block, so you can send only those you need:

```json
{
  "type": "document",
  "source": {"type": "file", "file_id": "<file ID>"},
  "title": "Setup guide"
}
```